**Q: How does the litigation-legal plugin handle a demand letter that we want to send?**

It uses two steps, intake and then drafting:

```
/litigation-legal:demand-intake [title]
/litigation-legal:demand-draft [slug]
```

In Anthropic's litigation-legal plugin (anthropics/claude-for-legal), the first command gathers context before any drafting begins. It covers payment, breach, cease-and-desist (C&D), employment separation and preservation letters. The second command drafts the letter from that intake. It runs an FRE 408 / privilege gate (FRE 408 is Federal Rule of Evidence 408), outputs the letter as a `.docx` file and writes a post-send checklist. Like all of the plugin's outputs, the letter is a draft for attorney review.